`setup renew-cert --output=dir:/data`, given to `docker compose run --rm`, does not trigger the install-time `init` arguments of a Claude Platform MCP tunnel (research preview, programmatic access). The CLI arguments after the service name replace the `setup` service's `command`, which holds those `init` arguments, and the service's `entrypoint` is kept.

```bash
docker compose run --rm setup renew-cert --output=dir:/data
# executes: /setup renew-cert --output=dir:/data
```